**The docs for Claude Platform on AWS mention an "Encryption keys" page, but I can't spot it in the Claude Console. Where is it hiding?**

It's a section rather than a standalone page. Open the Data retention page in the Claude Console (`platform.claude.com/data-controls/retention`) and check the dropdown menu at the top. **Encryption keys** is shown while **Organization** is selected there. That section is where you register AWS KMS keys, which requires the Admin role.

Attaching a registered key to a workspace is a separate step on the same page. Select the workspace from that dropdown menu, then select the key under **Encryption key**. This section goes through the AWS gateway, so IAM actions govern access to it as well.